"Output following this example format:" is the line that introduces the sample in a prompt built to constrain Claude with an example. Ahead of it come the role, the task and the input data wrapped in XML tags. After it come the sample structure and a request to apply that structure to the real items. In this shortened prompt, `{{DATA}}` marks where the input goes:

```text
As a Market Intelligence AI, your task is to analyze data about our competitors. Here is our competitor data:
<data>
{{DATA}}
</data>

Output following this example format:

<competitor>
  <name>Rival Inc</name>
  <overview>A 50-word summary.</overview>
</competitor>

Now, analyze AcmeGiant and AcmeDataCo using this format.
```